**Q: I administer Claude for my organization. Can I set up a connector centrally instead of walking every employee through authorizing it?**

Enterprise-managed auth in Claude is built for this. It lets admins provision Model Context Protocol (MCP) connectors for their whole organization through their identity provider (IdP). The admin authorizes a connector once. Users then inherit access through their existing IdP groups, and the connector is connected on first login. Anthropic describes the result as "zero-touch setup for the end user." The feature was among those that Anthropic, in its July 28, 2026 announcement of MCP 2026-07-28, said it had shipped for MCP in Claude that year.